The error text "prompt is too long", returned by the Claude API with status 400 and type `invalid_request_error`, has one meaning: the request's input exceeds the model's context window before any output is counted. The context window is all the text a model can reference while generating, including its own response. Every model returns this error in that situation. It is distinct from the case where the input fits and only the sum of input tokens and `max_tokens` goes over the window size.